**I had Claude build me a little habit planner on the Free plan. I'd love for it to keep what I type in and pull events from my calendar. Can it?**

Not on Free. Your planner is a custom artifact, the kind Claude builds when a request such as a quiz or planner fits none of its standard kinds. Two of the things you want are paid features: saving entries in an artifact, and connecting an artifact to your tools, such as a calendar or drive. Both come with the paid Claude plans, which are Pro, Max, Ultra, Team, and Enterprise. On the Free plan you can still ask for artifacts and make Claude Docs, Slides, and Design.